A chat interface that displays a Claude turn built from several web searches may show only the ending if it renders just the last Messages API response. When a server-tool turn is interrupted and resumed, its content is split, and the final response carries only the closing portion. The earlier portions are in the responses that came back with `stop_reason` `pause_turn`. Storing those is necessary both for displaying the entire turn and for carrying the conversation forward.